**Letting Cowork reach your systems directly**

Claude Cowork becomes more powerful when it can work with the tools a team already uses, and permissions and access stay in the user's hands when it does. The links between Cowork and those tools are called connectors. To add one, for example Slack or GitHub, navigate to Customize → Connectors inside Cowork and set it up from there.